**Q: Yesterday I started Claude Code with a custom persona through `--system-prompt`. I assumed that resuming without the flag would put it back on the normal prompt. Isn't that how it works?**

Not immediately. By default, Claude Code records the system prompt, flag text included, on a conversation's first request. Leaving the flag off on a later `--resume` or `--continue` launch doesn't erase that recording.

```bash
claude --system-prompt "You are a Python expert"
claude --continue
```

After the second command, requests still carry "You are a Python expert". Dropping the flag takes effect only once the conversation is compacted or when you begin a new conversation. The other system prompt flags, such as `--append-system-prompt`, linger in the same way. To stop using the recorded prompt sooner, resume with `--system-prompt-snapshot off`, which rebuilds the prompt on every request.